Switching a Claude integration on Microsoft Foundry from API keys to Microsoft Entra ID tokens does not call for a different URL format, since both authentication methods share one. The part that varies between customers is the first segment of the hostname, which is the name of their Foundry resource. Written with a placeholder for that name, the format is:

```
https://{resource}.services.ai.azure.com/anthropic/v1/*
```